An accounting supervisor approves journal entries before they post, and half-finished drafts slow her down. An entry arrives with amounts but no explanation, or with an explanation but nothing pointing to the backup, and she sends it around again.

For entries drafted in Claude Cowork, the remedy is to name every part of the output in the prompt. Her team lists the three pieces explicitly: Dr/Cr (the debit and credit lines), the memo, and the support reference. In an intercompany reconciliation the sentence reads, "For every true break, draft the journal entry with Dr/Cr, memo, and support reference." Asking for all three leaves the drafted entry one review away from posting. The review itself still happens; Cowork writes the draft to the working folder, where she checks it before anyone posts it.